To identify the company and frame the coming quarter, the cover of the earnings preview stacks three elements: a banner stating that the analysis is AI-generated, a header in the pattern Company name (TICKER) | Industry | Report date, and a title built around a theme particular to that quarter. Together with the thesis that follows them, these make up the first page of the HTML report that the earnings-preview-single skill in S&P Global's plugin generates for a single company.